An event-ticketing company normally serves its MCP tunnel in Claude Enterprise from three Docker Compose machines. To make room while changing the tunnel's certificate option, an operator took one added host out. The replacement install is now working, and she wants the third machine back in service.

Hosts get removed during this change for two reasons: to stay within three tunnel clients (pods and hosts) across all installs, or to remove the first install early. In both cases they are added back only once the second install, the one with the new certificate option, has passed the setup page's tool call test. The step comes after the first install has been removed. When adding the host, she uses the second install as its first host.